**Which host the PayPal plugin for Claude connects to**

The address `mcp.sandbox.paypal.com` is the connection target named in the Claude marketplace listing for the PayPal plugin. That plugin helps integrate payments, subscriptions, invoices and disputes through PayPal's APIs and its MCP (Model Context Protocol) server. Among the items the plugin includes, the one that makes the connection to this address is a connector called PayPal Sandbox.